**Q: I'm guessing the data sets stay the same for every tier in Anthropic's science differentiation skill. Is that so?**

That is the default. Rule R6 of the science reference in the `k12-lesson-differentiation` skill says numbers, data sets and material quantities should be identical across the below, at and above tiers unless one condition is met. They may be adjusted for the Below tier, and only if the investigative structure is fully preserved. This belongs to the broader rule that every tier shares the same phenomenon, investigation and core explanation task while the supports vary.